# Pull request notes: safer Bundle updates in our Python client

This change affects how our client handles failures from the Claude Tag API, a beta limited to Claude Enterprise organizations. It covers the repository and plugin lists of a Claude Tag Bundle.

## Plugins go out in small steps

After a `503` on a request that added many plugins, the client splits the work. Every request replaces the list, so sending only the new plugins would drop the existing ones. This local helper builds each list to send:

```python
def next_plugin_list(current, wanted, step=3):
    missing = [p for p in wanted if p not in current]
    return current + missing[:step] if missing else None
```

The `current` argument comes from a fresh read. A plugin `503` means that Anthropic couldn't read the list or complete a check, and the change might have been stored anyway. When the helper returns `None`, nothing is missing and no retry happens. The step of 3 is our own choice.

## Repositories are reread too

GitHub failing or refusing Claude's requests can cause a repository `503`, as can a check that Anthropic couldn't complete. Part or all of the change might be stored, so the client reads the list before deciding to retry.

Both paths use exponential backoff with a capped number of attempts, because some causes last.

## Dispatch on code, then status

```python
def error_code(body):
    return body["error"].get("details", {}).get("error_code")
```

An unlisted or absent code is handled by HTTP status. Access errors arrive as `403`, while settings and channel errors arrive as `400`, apart from `environment_not_found` at `404`. The client doesn't compare message text literally, since braces in published messages mark variable parts. Our logs gloss "place" as a channel or workspace.